**When, for what, and how much: one usage row**

A single line of a Claude token usage report states a time period, a combination of dimensions, and the tokens counted for that combination. In the beta Get Token Usage By Dimension endpoint of the Claude API (`GET /v1/organizations/analytics/usage`), the period is given by `starting_at` (inclusive) and `ending_at`, the dimension values by `group`, and the token counts by `usage`. Those four fields make up each element of the response's `data` array.